**Q: How do I turn on acceptance tests for the Anthropic Terraform provider?**

Set the `TF_ACC` environment variable when you call the repository's test script:

```sh
$ TF_ACC=1 scripts/test
```

Without that variable, `scripts/test` in anthropics/terraform-provider-anthropic executes the schema and unit tests and leaves the acceptance tests out. Be aware of the cost before you opt in. Acceptance tests interact with real resources in the cloud, so a run with `TF_ACC=1` could incur fees. That risk is why the project keeps them off unless a developer enables them.